**Test plan: Python fixtures for a Security posture activity handler**

Tests for code that reads the Compliance API Activity Feed can start from one realistic activity and vary it. This fixture is a person's first attestation (recorded value) for a security control.

```python
BASE = {
    "id": "activity_01Hq7ZtYc4Vb2NmKx8RsPd3W",
    "type": "org_security_control_attestation_updated",
    "created_at": "2026-10-20T15:04:00.220114Z",
    "organization_id": "org_01JuY4bkwkH1x4PodBJaWmh2",
    "organization_uuid": "91012d09-e48b-438e-a489-1bebfd8fa6f9",
    "actor": {
        "type": "user_actor",
        "email_address": "priya@example.com",
        "user_id": "user_01WxYzAbCdEfGhJkMnPqRsTu",
        "ip_address": "192.0.2.34",
        "user_agent": "Mozilla/5.0...",
    },
    "control": "directory_sync_enabled",
    "action": "attested",
    "status": "accepted_risk",
}

FIELDS = ("control", "action", "status", "previous_status", "review_date")

def extract(activity):
    return {name: activity.get(name) for name in FIELDS}

assert extract(BASE) == extract({**BASE, "review_date": None})
```

`FIELDS` lists the five string fields that this activity type adds to the standard Activity object. The assertion checks that a missing key and a `null` value are handled alike.

1. **First attestation.** `BASE` has no `previous_status`, because that field, the value before the change, is absent when `action` is `attested`.
2. **End date.** Add a `review_date`, an ISO 8601 date for the UTC day on which the attestation is due to end. Also test without it, since it is absent after a clear or a save with no end date.
3. **Each status.** Cover `completed`, `accepted_risk` and `control_failed`, plus a cleared attestation that has no `status`. Reviewed on an information-only control arrives as `completed`.
4. **Another control.** Swap in `oauth_conditional_access`. The handler must treat `control` as an opaque string and must not parse it.
5. **Surprises.** Supply an unlisted `action` or `status` value and an extra key. The unlisted values should pass through, and the unexpected field should be ignored.